Workspace membership determines where a Workload Identity Federation service account on Claude Platform can be used. The service account (`svac_...`), which is the non-human identity behind a federated token, must be a member of a workspace before federated tokens can act in it. Each service account holds an implicit membership in the organization's default workspace. Other workspaces need explicit memberships, which the Admin API manages.